**What sequence keeps our agents usable when we shut off dynamic workflows on self-hosted Claude Managed Agents?**

Change the agents first and the server last. While dynamic workflows (beta) are off, you can't start a session with an agent that still has them.

1. List your agents and find those whose multiagent type is `multiagent_20261001`. Their owners turn workflows off in the agent's workflow settings.
2. Where a scheduled deployment or a client uses an earlier version of such an agent, ask its creator to switch to the new version.
3. Add the setting below to the settings file (not `.env`) and apply the change.

```yaml
workflows:
  enabled: false
```

Runs that are already open continue until they finish or you end them.